A content team can have every writer start from the same word counts, structure, and voice references without anyone re-deriving the house style. In Claude Cowork, one person spends a few minutes telling Claude the brand's rules for the task, then sends "Make what we've done in this task so far into a skill called /repurpose-webinar." That person should review the result and save it if Claude has not done so. What they end up with is a custom skill, `/repurpose-webinar`, which applies those standards on later runs and can be shared with teammates.